Claude Code, Anthropic's coding product, runs in the terminal, where Anthropic says it works with all of the user's CLI (command line interface) tools alongside popular IDEs. It also integrates with editors in two forms. One is a native extension for VS Code, which also covers Cursor and Devin Desktop. The other is a terminal plugin for JetBrains IDEs.